"No seat assigned" in the Seat tier field of the Claude for Government Account tab means you have no seat tier, the entitlement that provides Claude usage. You can still sign in and see the portal, but you cannot send any messages to Claude. The Usage tab shows "No seat tier assigned" where your allowance would be. Ask your organization's owner to assign you a seat.